To read the guidelines for Anthropic's bug bounty, a security researcher looking at Claude Code Action would go to hackerone.com/anthropic, which is Anthropic's program page on HackerOne. That page defines the Bug Bounty Program Guidelines. The pointer to it is found in SECURITY.md, the security policy of the GitHub repository anthropics/claude-code-action.